**Our Claude tasks are mostly routine, but the cost has a long tail. I heard delegation wins there. Can I just compare bills and switch?**

Compare accuracy too. Routine work with a long cost tail is one of two situations where the orchestrator strategy, a frontier Claude model delegating bulk work to cheaper workers, came out ahead in Anthropic's testing. That result came from an easy slice of BrowseComp on earlier models, and it has a limit: it includes only problems that the delegated setup got right in every run.

So the measurement doesn't show how delegation performs on problems outside that slice. Before adopting it, run this case on your own tasks and record both the score and the cost.